An e-learning startup generates course modules overnight. Its worker marks a module finished whenever a reply arrives with nothing to continue from, and some truncated modules get published.

The worker uses Resumable Messages, the Claude API beta (header `resumption-2026-10-08`) in which a resumable response has an `available` token in `stop_details.resumption`. A missing token alone doesn't mean success, so the worker must read `stop_reason`. A value such as `end_turn` means the turn ends. If the reason is `max_tokens`, `server_timeout` or `pause_turn` and no `available` token came with it, `stop_details.resumption` has some other type, such as `unavailable`. The reason `model_context_window_exceeded` also belongs with the responses that have no token.

The startup can route those four stop reasons to separate no-token handling, apart from the `end_turn` path.